"Can we sign? What has to change?" are answered in two sentences near the top of a Data Processing Agreement review memo, followed by issue counts:

```markdown
**Issues:** [N]🟢 [N]🟡 [N]🟠 [N]🔴
```

Above that sit a role-dependent work-product header, taken from `## Outputs` in `~/.claude/plugins/config/claude-for-legal/privacy-legal/CLAUDE.md`, and lines for direction (processor or controller), review date and attachment (MSA or standalone). Below it are the headings Term-by-term, Privacy policy consistency, Recommended redlines (consolidated) and "If they won't move". This is the memo template of `dpa-review`, a skill in the privacy-legal plugin of Anthropic's claude-for-legal repository.